**`claude_skill_downloaded`**

`claude_skill_downloaded` is an activity type in the Compliance API feed (`GET /v1/compliance/activities`). It records a member explicitly downloading a skill's files to their device, which can happen in three ways: the Download action in Claude, saving a single file from the skill viewer, or an install the member asked one of their Claude apps for. The type leaves out background syncs to the Claude apps, viewing a skill in the app, and services that read a skill on the member's behalf.